**Unblocking someone on deadline**

A translator at an emergency management office hits her usage cap two hours before a public notice is due. Waiting for the limit to roll over isn't practical.

In Claude for Government, an organization owner can open the **…** menu on her card on the **Users** page and choose **Reset usage limits**. This clears what she has used of both her 5-hour and 7-day spend limits so she can continue immediately. Her usage still appears on the **Analytics** page.

Two conditions apply. The action shows only while the **Let organizations manage their own seat tiers** setting is on, and a tenant administrator controls that setting. Limits also can't be reset for users on Anthropic-managed tiers, so if her tier is one of those, she has to wait for the reset.